The browser use tool is a client-side tool on Claude Platform, meaning your application executes its calls. When Claude calls a member tool such as `navigate`, `left_click`, or `screenshot`, your own browser automation performs the action. Anthropic does not run browser actions, and it does not retain page content beyond standard API handling. The page text and screenshots you send back are treated as API request content.